**Event-Driven Subscription Pattern**

The Event-Driven Subscription Pattern in the Zoom plugin's Windows Video SDK skill rests on a rule that the skill marks as critical: video subscription must be event-driven and manual. Four callbacks of the Zoom Video SDK for Windows each carry one task.

1. `onSessionJoin`: subscribe to self video.
2. `onUserJoin`: subscribe to new remote users.
3. `onUserVideoStatusChanged`: re-subscribe when video turns on or off.
4. `onUserLeave`: unsubscribe and clean up.